**Showing which step of a C# service sent a message to a Claude session**

A service that posts user messages to a Claude API session can show in its OpenTelemetry traces which of its own steps did the posting. It starts a span named for the step from its `ActivitySource` and sends the `user.message` event before that span ends. In the Anthropic C# SDK the sending method is `Send`, under `client.Beta.Sessions.Events` in the beta surface.

```csharp
var source = new ActivitySource("MyService");

using (source.StartActivity("summarize_issues"))
{
    await client.Beta.Sessions.Events.Send(session.ID, parameters); // user.message event
}
```

Register the name `"MyService"` with `AddSource` on the same tracer provider that adds `com.anthropic.sdk.csharp*`.